On her first day, a junior developer at a translation agency is told to get herself a key so that she can start building with Claude. A search leads her to `GET /v1/organizations/api_keys/{api_key_id}`, and she begins writing a request in the hope that it will show her own keys or hand her a new one.

That route does not match her goal. The path belongs to the Admin API's Retrieve API Key endpoint, which is intended for programmatic key management: it looks up one existing key in an organization by ID, requires an Admin API key, and never returns a secret value. Someone who wants to view or create their own API keys should open the API keys page in the Claude Console. The endpoint suits her agency's administrator, who might script lookups of keys across the organization.